Dmitri supports a recruiting team whose browser agent fills in a multi-step job posting form. It located a field on the first step, moved to the next page, and then tried to reuse the same handle. He wants to know whether that handle was still good.

It was not. The `target` of the browser toolset's `form_input` action in the Claude Messages API is a `BrowserRefTarget`, which identifies an element by reference:

```json
{"type": "ref", "ref": "ref_7"}
```

The `ref` string is one returned by a prior `read_page` or `find` result. Such references have two limits. They are scoped to the tab that produced them, and they become stale after navigation or a major re-render. Moving to the second step was a navigation, so the fields there need references from a new `read_page` or `find` result in that tab.